Every Friday afternoon, a revenue operations analyst copied figures from several systems into one document so her boss could see how the quarter looked. Travis Bryant, Head of US Mid-Market GTM at Anthropic, hands that assembly job to Claude Cowork and says his Friday forecast saves him about three hours per week. It is a scheduled skill, so it runs without him starting it. The skill draws on three kinds of input. From Salesforce's Forecast tab it pulls opportunity records and submitted commits. From BigQuery it pulls token spend. From a handful of internal documents it pulls notes. It then assembles everything into a single-page web report in the exact format that Anthropic's sales leadership wants to read.